**We had a model write the gold answers for our Claude eval to save time. Similarity scoring against them should be fine as long as that model is strong, no?**

No. Similarity to a model-written reference rewards imitating that model rather than being correct. You have two better routes. One is to replace reference similarity with a rubric or a pairwise judge, which compares two outputs directly. The other is to have a human verify a sample of the references first.

One rule has no exception: when the eval's question is model A versus model B, A's outputs can never be the gold answers. Check which model wrote your references against the models you plan to compare.